Super.com is a listing in the Claude marketplace, found at claude.com/marketplace/plugins/super-com. Its tagline reads "Compare hotels and find the lowest rate." The integration lets a person look for hotel deals on Super.com without leaving Claude, and the listing page offers an "Add to Claude" link. The listing describes its purpose in the words "Find hotel deals on Super.com, right inside Claude."